# Decision guide: should `browserFallback` be on?

In Claude Desktop on 3P (19.28495.1 or later), `browserFallback` lets an LLM gateway or Amazon Bedrock sign-in move to the browser when the OS identity broker, the operating system's Microsoft sign-in component, is missing, faulty, or unable to use your `issuer`. The broker is the most reliable flow for Microsoft Entra Conditional Access policies that demand a compliant device, a managed device, or token protection, since it always carries the device identity claim that they evaluate. Answer these questions before allowing a second route.

**Does a Conditional Access policy require token protection?** Leave the fallback off. Your policies apply in the browser too.

**Does a policy require a compliant or managed device?** The fallback is usable only if the default browser is integrated with device identity.

**Do you rely on brokered sign-in alone?** Leave it off. The fallback needs `http://127.0.0.1/callback` registered beside the broker's redirect URIs under **Mobile and desktop applications**, and with that address in place Entra ID accepts a browser sign-in for the app registration on any device.

**Is the broker the only permitted holder of refresh tokens in your organization?** Leave it off. After a fallback, Claude Desktop stores any refresh token that Entra ID returns.

**Does your tenant require consent for `offline_access`?** Grant it before enabling the fallback. The browser sign-in can request that scope, and the broker never does.

**Has brokered sign-in been tested with the fallback off?** If not, run that test first. A sign-in that completes through the browser conceals any fault in the broker.